A veterinary clinic's scheduling tool sorts incoming messages into appointment types with Claude Sonnet 4.6. The project's requirements state that the sorting must be as repeatable as possible, which is why the call sets a low randomness value. Version 1.x of the `anthropic` Python SDK raises a `TypeError` on that argument, and the developer considers writing raw HTTP calls to get around it.

The SDK's `extra_body` argument makes that unnecessary, since its contents are merged into the request JSON as-is:

```python
# 0.x
client.messages.create(..., model="claude-sonnet-4-6", temperature=0.2)

# 1.x
client.messages.create(..., model="claude-sonnet-4-6", extra_body={"temperature": 0.2})
```

Three conditions must all hold. The code sends API version `2023-06-01`; the pinned model accepts the parameter, as Sonnet 4.6 does; and the code visibly depends on it, for example through a documented determinism requirement or an A/B test on temperature. If any condition fails, `temperature`, `top_p` and `top_k` should be deleted.